**Q: I've rewritten all my string settings as objects for version 0.2.0 of the Anthropic Terraform provider. What about the places that only read those values, like conditions and outputs?**

A: Those need attention as well when you upgrade from 0.1.0. Version 0.2.0 turned settings such as `effort = "high"` into objects such as `effort = { high = {} }`, so an expression that reads one must be edited. This comparison:

```hcl
model.effort == "high"
```

becomes:

```hcl
model.effort.high != null
```

An output that passes such a value on changes type. Configurations that read that output through `terraform_remote_state` will see the new type.